A site reliability engineer's cleanup job retried a request to remove a Slack channel from Claude Tag, and the second attempt logged a 404. That result is expected from Remove Slack Channel in Anthropic's beta API:

```
DELETE /v1/organizations/claude_tag/slack_channels/{id}
```

The channel's identifier starts returning 404 as soon as the removal request returns, even though sessions, memory and other data are deleted in the background, so removing it again yields 404. The job should also be ready for two cases that return 400: a group direct message, and a channel that holds configuration this API does not manage.